**Q: My understanding is that the Claude for Manufacturing plugin asks before it changes anything in our systems, and that my team doesn't have to learn commands. Have I got that right?**

Yes on both points, according to the plugin's README. People using Claude for Manufacturing describe what they need in their own words, and the matching skill picks up the request, so there is nothing to memorize. On changes, the README says that every skill that would change something pauses first, and it puts the rule this way: "nothing is applied, sent, or written to your systems without your say-so." The skill stops, and the change goes ahead only after the user approves it.